Daniel handles software procurement for a hospital network. A department head has heard that individual Claude conversations can now be labeled with a budget code and asks him whether their organization can use this.

The answer depends on their plan and eligibility. Tags on chats and sessions, which let users mark a chat, a Claude Code session, or a Cowork task with a cost code such as CC-1042, went into beta in an Anthropic announcement dated December 11, 2026. Anthropic makes that beta available to eligible organizations on Claude Enterprise. Daniel therefore has two things to confirm: that the network is on Claude Enterprise, and that it is an eligible organization. Even when both hold, the feature is off by default until an Owner turns it on in Organization settings.